An application fires 20 requests at the Claude API within one second and receives rate limit errors, although its organization is allowed 60 requests per minute. This outcome is possible because a per-minute figure may be enforced on a finer time scale, so that 60 per minute becomes 1 per second. Brief bursts can therefore trip a requests per minute (RPM) limit that the minute's total traffic would satisfy.